**Creating a Skill on Microsoft Foundry**

Owen supports the sales team at an equipment manufacturer that uses Claude through its Microsoft cloud account. He is adapting a script that uploads quote-writing instructions, and the script passes its key as a bearer token, as the command for `api.anthropic.com` does.

On Microsoft Foundry, the request that creates a Skill (files in one top-level directory with SKILL.md at its root) carries the key in an `api-key` header rather than an `Authorization: Bearer` header:

```bash
curl https://$ANTHROPIC_FOUNDRY_RESOURCE.services.ai.azure.com/anthropic/v1/skills \
    -H 'Content-Type: multipart/form-data' \
    -H 'anthropic-version: 2026-10-21' \
    -H "api-key: $ANTHROPIC_FOUNDRY_API_KEY" \
    -F 'files[]=@/path/to/file'
```

Owen swaps that header and updates the address. The host begins with his Foundry resource name, `$ANTHROPIC_FOUNDRY_RESOURCE`, and the path is `/anthropic/v1/skills`. The multipart body, the `files[]` parameter and `anthropic-version: 2026-10-21` need no change.